`profile_info_required` is a status that QuickBooks can return when business_name or industry is missing. The `smb-onboard` skill in Anthropic's Small Business plugin tells Claude how to respond: call the `quickbooks-profile-info-update` tool with the business name the owner gave in interview question 1 ("What kind of business do you run? Give me the one-liner."), and then run `cash-flow-snapshot`. The skill instructs Claude to collect the missing information first and not to skip the recipe.